A technology lead at an investment advisory firm keeps an inventory of every integration the staff uses. Before adding a connection between Claude and the firm's portfolio data, he wants the exact names of the tools it comes with so he can record them.

The Claude marketplace listing for the Black Diamond plugin, which provides client, portfolio, and performance data for advisors, names six tools:

- `blackdiamond_ask_data_warehouse`
- `blackdiamond_get_navigation_links`
- `blackdiamond_get_user_context`
- `blackdiamond_invoke_tool`
- `blackdiamond_search_help_documentation`
- `blackdiamond_search_tools`

Every name begins with the prefix `blackdiamond_`. Two are "get" tools, two are "search" tools, and the remaining two are `blackdiamond_ask_data_warehouse` and `blackdiamond_invoke_tool`. He can copy these six identifiers into his inventory under the Black Diamond plugin for Claude.